`GET /v1/organizations/analytics/summaries`, the Claude API's Get Activity Summaries endpoint for Claude Enterprise organizations, returns a daily series. Its `data` array holds one entry for each day, sorted by ascending date. The series begins on `starting_date`, which is included, and stops before `ending_date`, which is excluded. The response uses the `data` / `next_page` envelope shared by the other analytics list endpoints. This request, made with a `read:analytics` key, covers January 15 and 16:

```
GET /v1/organizations/analytics/summaries?starting_date=2026-01-15&ending_date=2026-01-17
```